Snyk's Claude Compliance API integration gives security and compliance teams a complete inventory of their Claude Enterprise environment. The inventory includes models, approved MCP (Model Context Protocol) servers, and tool-level permissions. It appears in the Snyk platform that those teams already use to govern the rest of their stack.